**Q: If Anthropic is merging far more code now, surely more of it gets rolled back too?**

According to Anthropic, the opposite happened. In its December 8, 2026 article "Our PRs doubled every 45 days. Here's how code review kept up.", the company reported that reverts fell by about two thirds while it landed more than seven times as many changes. A revert is a change that undoes an earlier one, and a PR is a pull request, a proposed code change submitted for review. Those figures cover the Claude Code CLI (its command-line interface) and the Claude apps. The article's subject is how Anthropic decides which changes need a human reviewer.